An open-source maintainer, Oksana, is writing a starter container configuration for new contributors and wants the setup that Anthropic itself suggests for getting its coding CLI installed. The README of the `claude-code` Dev Container Feature, in the GitHub repository anthropics/devcontainer-features, recommends for most setups that both the Node.js feature and the Claude Code feature be added explicitly. Features are components listed in `devcontainer.json`, and the recommended block is:

```json
"features": {
    "ghcr.io/devcontainers/features/node:1": {},
    "ghcr.io/anthropics/devcontainer-features/claude-code:1": {}
}
```

The first entry adds the Node.js feature, and the second installs the Claude Code CLI globally. The Claude Code feature requires Node.js and npm in the container, and its own automatic installation of Node.js is best-effort. Listing the Node.js feature is one of the documented ways to meet that requirement.